**Sizing up a migration before claiming a domain**

How many employees hold personal Claude accounts, which plans are they on, and when were they last active? A Claude Enterprise admin can answer these questions after domain verification, without starting a claim. The review step of domain claiming displays the Free, Pro, and Max accounts on the domain that sit outside the organization, giving email address, plan type, creation date, and last active date for each, with CSV export. This is also the moment to see who is missing from the identity provider (IdP), because those people can't sign in after migration unless they are added.